**Our support lead unlinked a customer in the Console and the customer heard nothing. Wasn't there supposed to be an email?**

Not for a Console unlink. With Linked billing in Claude Platform OAuth (beta), Anthropic emails the customer's Admin and Billing members when you unlink from your back end, by either route: the revocation request to `auth.claude.com` or the Claude API. Unlinking in the Claude Console doesn't trigger that email.

Switching to a back-end unlink doesn't take the job off your hands. Anthropic doesn't guarantee that an email is sent or delivered, so tell the customer yourself every time you unlink them, whichever method you use.